A computer science student building a study-group video app for her capstone project has her Zoom credentials but doesn't know which fields belong in the login token her server must sign.

Zoom Video SDK uses a JWT (JSON Web Token), and the authorization reference in the partner-built Zoom plugin for Claude lists its claims. `app_key` holds the SDK Key. `tpc` is the topic, meaning the session name. `role_type` is 0 for a participant and 1 for a host. `user_identity` is an optional unique user identifier. `iat` is the issued-at timestamp, and `exp` is the expiration timestamp.

The payload in the reference looks like this:

```javascript
const payload = {
  app_key: SDK_KEY,
  tpc: topic,
  role_type: role,
  user_identity: userIdentity,
  iat: iat,
  exp: exp
};
```

Her server fills in these values and signs the payload with the SDK Secret.